**Q: California is just the UBE with a local add-on, right?**

No, at least not as the `bar-prep-questions` skill describes it. That skill, from the Law Student plugin in Anthropic's claude-for-legal repository, places California among the non-UBE state-specific exams, meaning the state runs its own test in place of the Uniform Bar Exam (UBE).

In the skill's account, the California exam consists of the GBX, essays with California-specific subjects, and a Performance Test. The California-specific subjects it names are Community Property, CA Civil Procedure/Evidence distinctions, and CA Professional Responsibility. UBE states that add a separate state law component, such as the NY Law Exam, are a different category in the skill.